Once thinking can no longer be switched off, the answer shares its token allowance with the model's reasoning and no longer reliably sits at index 0 of the response. That is the situation for code moving from Claude Opus 5 with thinking disabled to Claude Fable 5.2. Two edits address it. Pick content blocks by their `type` in place of `content[0].text`, because `thinking` blocks arrive first. Then reconsider `max_tokens`, which counts thinking and response text together.